# Actions that break Claude Code's prompt cache

Claude Code sends the full context with every request, and the API reuses earlier work by matching the start of the request, called the prefix, against content it recently processed. Nine actions can make the next request miss part or all of that cache:

- switching models
- changing effort level
- turning on fast mode
- connecting or removing an MCP server
- enabling or disabling a plugin
- denying an entire tool
- compacting the conversation
- accumulating many images
- upgrading Claude Code

The penalty is paid once. One turn runs slower and costs more, and then the new prefix is cached. Most of these actions can be avoided in the middle of a task.

Several items on the list come from separate caches. Every model has a cache of its own, so after `/model` the next request reads the whole conversation history without a single cache hit, although not a word of it changed. On most models, a mid-session change of effort level has the same result, and Claude Code asks for confirmation first while the cache is still warm, meaning not yet expired. Fast mode and standard speed also cache separately, so turning fast mode on or off leaves the next request unable to use what the other speed stored. The first activation in a conversation bills everything so far as a cache write at fast mode pricing, which is why the start of a session is the cheap moment to enable it.

Other items come from a changed prefix. Tool definitions belong to the system prompt layer at the front of the request, so the cache invalidates when the set of definitions differs between turns. The advisor tool is an exception. Its definition sits after the cache breakpoint, so enabling or disabling `/advisor` leaves the cached prefix intact.